**Lending the assistant's tools to another program**

Ravi is building an internal automation and wants it to borrow his coding assistant's tools instead of writing his own. He starts this command and connects his program to it:

```
claude mcp serve
```

The command gives another program access to Claude Code's tools. His administrator, who manages Claude Code in the terminal from the Enterprise Admin Console, needs to know the side effect: calls from that other program skip the organization's permission rules.

One protection remains. The sandbox that comes from **Allowed egress hosts**, the console's list of hosts that Bash commands can reach, still applies. That sandbox runs on macOS, Linux, and WSL2; on native Windows, or where the sandbox can't start, the list doesn't limit Bash commands. The administrator can't limit the permission bypass from the console or managed settings. Only controls outside Claude Code limit it.